**Forty workspaces, one S3 setup: do I have to click through everything?**

*I've got dozens of Claude workspaces that need customer-owned storage for Enterprise Frontier Safeguards. Please tell me there's something besides the web UI.*

There is. Customer-owned storage, the beta Enterprise Frontier Safeguards (EFS) feature that holds a workspace's Sealed Safety Data in your own bucket, has two setup routes on Amazon S3: the Claude Console and the Admin API. The Admin API suits your case, since it's meant for scripting the setup or managing many workspaces.

It won't remove the Console entirely, though. Most steps work through the API, but the setup file still has to be obtained from the Claude Console, so plan for that manual step alongside your automation.